Priya runs marketing for a small chain of bakeries. She inherited the company's website analytics from someone who left, and she doesn't know whether any of it was set up correctly. She already works in Claude and would like to review the setup there.

GA4 Audit by Markifact is made for this job. It is a plugin listed in the Claude plugin marketplace, and it audits Google Analytics 4 (GA4) properties from within Claude. Its listing opens with the line "Audit Google Analytics 4 in Claude."

Priya can find the listing at https://claude.com/marketplace/plugins/ga4-audit-by-markifact. According to that page, the plugin runs 58 checks on a GA4 property and scores each one Pass, Evaluate or Fail. It then fixes what it can, after she gives her approval.